`params.system("Be brief.")` shows the pattern for optional fields in Anthropic's beta Rust SDK for the Claude API: each optional field has a setter that carries the field's name. In this case the setter fills the `system` field of message request params.

```rust
let params = params.system("Be brief.");
```

Types that have several required fields offer `builder()` and `build()`. Struct literals for the SDK's types do not compile.